**Using Claude apps without an Anthropic API key**

A developer with no Anthropic API key can still use Claude Code if the employer purchased Claude through Google Cloud. The sign-in relies on Google Cloud credentials, requests travel through the Google Cloud project that the company owns, and the bill comes from Google Cloud. The same holds for Claude Desktop. This is how Claude Models on Google Cloud (Google managed) serves both apps.